Hiro has stood up a brand-new LiteLLM gateway for a retailer's 300 head-office staff, who will sign in from Claude Desktop through Okta. He has started a spreadsheet of user IDs to enter one by one, because LiteLLM rejects anyone who has no user record.

He can drop the spreadsheet. When a gateway used with Claude Desktop single sign-on has no existing user records to preserve, it can create them at first sign-in. In LiteLLM, Hiro adds `user_id_upsert: true` under `litellm_jwtauth`:

```yaml
general_settings:
  enable_jwt_auth: true
  litellm_jwtauth:
    user_id_jwt_field: sub
    enforce_rbac: true
    user_id_upsert: true
```

He keeps the rest of the settings that validate the token, including `JWT_PUBLIC_KEY_URL`, `JWT_AUDIENCE` and `JWT_ISSUER`. For Entra ID, the ID field would be `oid`. Token validation in LiteLLM requires an Enterprise license, a database and a master key.